Every time Mei-Ling rotates a credential for her fintech team's Claude Code setup, her runbook bounces the autoscaling process afterward. She wonders whether that step is still needed.

The answer depends on the version and on how the secret is supplied. In Claude Code self-hosted environments, in public beta on Team and Enterprise plans, the orchestrator starts runners (the processes that execute cloud sessions on your hosts) as sessions queue. On Claude Code v2.1.347 or later, the orchestrator picks up a new environment secret from its `--environment-secret-file` without a restart. She can confirm the change by finding this log message:

```
holds a new environment secret
```

A restart is still required in three cases: the orchestrator runs a version earlier than v2.1.347, it reads the secret from a variable, or it reads the secret from a Kubernetes `subPath` mount.